**How to reconcile a project report with its total**

A report by project or project tag from the Usage and Cost Analytics API on Claude Platform (beta, header `analytics-usage-cost-2026-08-24`) can be checked against a total. To get the total, send the same request without its group-by values. If the sum of the rows differs only in the last few decimal places, the cause is rounding. For a bigger gap, work through four steps in order.

1. **Count the unassigned rows.** Rows with no project or no tag value are an expected part of a report and belong in the sum. A row with no project ID holds, among other things, usage outside a project and part of each claude.ai Research run's cost. The messages of the chat that ran Research are still under its project.
2. **Compare refresh timestamps.** Every response has `data_refreshed_at` beside `data`. In Java and PHP the field is `dataRefreshedAt`, and in C# and Go it is `DataRefreshedAt`, beside `Data`. When the report and the total show different values, the data was refreshed between the two requests, so send both again.
3. **Check pagination.** With matching timestamps, confirm that your code read every page of the report.
4. **Resend both requests.** If every page was read, repeat the report and the total, because results can change from one page to the next.

Step 4 exists because the timestamp can't reveal such a change. All pages of one report repeat the timestamp of the first page, so identical values across pages prove nothing about whether the results moved while you were reading.